Juno's founders chose a model for their chronic illness health assistant by running a head-to-head usability test. It involved 100 people living with chronic illness. Each participant asked a real health question, such as describing a symptom and asking what to do, and then scored how useful every model's answer was. According to the Claude customer case study on Juno, Claude Opus scored highest of the models the founders tried.